# Design note: syncing checked-in agent definitions to Claude Managed Agents

A CI job that applies agent definitions from a repository to Claude Managed Agents (beta, header `managed-agents-2026-04-01`) has to account for how updates treat versions and the `multiagent` block, the field that lets one agent hand work to others as subagents or in dynamic workflows.

**Repeated runs.** The job can apply every definition on each run without inflating history. An update that matches the current configuration creates no version, and the API returns the one that already exists.

**Order of application.** Apply worker agents first, then the agents that list them in `predefined_agents`. A reference with no `version` is resolved to the latest version at the time it is written, and it ignores versions published afterward. It is written when the listing agent is created and rewritten whenever an update to that agent carries the list. Sending the list after the workers are updated therefore picks up their newest versions.

**Deleting a line from a definition.** With `multiagent_20261001` on both the stored side and the update side, an absent setting is not reset. It keeps its stored value, whether it lives at the top of the block or within `subagents` or `workflows`. The job must send `null` for a setting to return it to its default. If `coordinator` is the type on either side, the opposite holds: the update overwrites the full block, and absent settings get defaults.

**Metadata.** Removing a key from the checked-in file leaves it on the agent, because metadata merges per key and omitted keys persist. The job should send removed keys with a `null` value, such as `metadata={"team": None}` in Python.